Library patrons calling about an online renewal form often can't find the button at the bottom of a long page, and the library's web technician asks whether staff could move the page for them. Remote assist in the Zoom Cobrowse SDK lets the agent scroll the customer's page. The zoom-cobrowse-sdk skill in the partner-built Zoom plugin (anthropics/knowledge-work-plugins) notes that scrolling is the only supported type, so `remoteAssistTypes` holds just `'scroll_page'`.

```javascript
const settings = {
  remoteAssist: {
    enable: true,
    enableCustomerConsent: true,        // Customer must approve
    remoteAssistTypes: ['scroll_page'], // Only scroll supported
    requireStopConfirmation: false      // Confirmation when stopping
  }
};
```

Here `enable: true` turns the feature on, and `enableCustomerConsent: true` means the patron must approve it. `requireStopConfirmation` governs the confirmation when stopping, and the example sets it to `false`.